**`max_tokens` and thinking tokens on Claude Opus 5.6**

`max_tokens` is the output limit of a Messages API request, and on Claude Opus 5.6 it also covers thinking tokens. Those tokens are billed as output tokens whether or not their text appears in the response. A lower effort level reduces how many are spent. With the Python SDK:

```python
client.messages.create(
    model="claude-opus-5-6",
    max_tokens=16000,
    output_config={"effort": "low"},
    messages=[{"role": "user", "content": "..."}],
)
```